After a product launch ended, an Owner removed the set of tools she had attached to the launch channel. Claude in Slack could still reach the company's main repository from that channel, and she suspected the change hadn't saved.

The change did save. In Claude Tag (Team and Enterprise plans), access comes in access bundles, which are named sets of connections, repository grants, domains, plugins, and instructions. Bundles attach to three scopes: the organization-wide Slack page, a workspace, or a single channel. Scopes stack downward, so a channel sees the union of everything above it plus its own, and narrower scopes only ever add.

Detaching a channel's bundle therefore removes only that channel's additions. The bundles on the workspace and on the Slack page still apply there, and the repository she noticed is granted at one of those higher scopes.